The head of engineering at a fintech company cares about Claude activity in her web and mobile teams only, yet the report she receives covers all staff.

The Claude API's Get Activity Summaries endpoint can be scoped to RBAC (role-based access control) groups with the `filter[]` parameter, written as `dimension:value`. The only supported dimension is `rbac_group_id`. Repeating the parameter ORs across groups, up to 100 entries, so two filters cover members of either team:

```
GET /v1/organizations/analytics/summaries?starting_date=2026-03-01&filter[]=rbac_group_id:{id}&filter[]=rbac_group_id:{id}
```

Each `{id}` can be the tagged id (`rbac_group_...`, as emitted in responses and by the spend-limits API) or a bare group UUID. Seat, invite and adoption-rate fields are null on scoped rows. The endpoint is for organizations on a Claude Enterprise plan and needs an API key with the `read:analytics` scope.